The `policy_categories` list in a Safety Cases API (beta) response follows the `determination` sent with it. Alongside `violation`, it must hold at least one and at most four categories that the team confirmed, for example `cyber`; `other` covers a violation that matches no category. Anthropic's API rejects `benign` and `undetermined` with a 400 error. Alongside `no_violation`, the field is either omitted or sent as an empty list.